A check that needs several commands and knowledge of the environment should be reduced to one target, for example `make test` or `npm test`, whose exit code is non-zero when something fails. The engineer who runs the Claude session does this work, then records every command in the Commands section of `CLAUDE.md`, the file Claude reads at the start of a session, next to a sample of what healthy output looks like. Nothing has to be adopted beforehand, though the tests and the build must each run locally from a single command. Anthropic's AI-native SDLC playbook gives these as the first steps of the feedback loop.